# List Federation Rule Workspaces: purpose, access and behavior

Among the organization endpoints of the Claude API, List Federation Rule Workspaces answers a narrow question: given one federation rule, in which workspaces is it enabled? Each pairing of the rule with a workspace is called a workspace enablement. The method is `GET`, and the path is `/v1/organizations/federation_rules/{federation_rule_id}/workspaces`.

Access depends on the kind of credential presented. The caller authenticates with an OAuth access token whose scope is `org:admin`. An Admin API key cannot be substituted for it; the endpoint does not accept one.

The endpoint has the outward form of a paginated list, with `limit` and `page` query parameters and a `next_page` value in the response. Its behavior is simpler than that form suggests. All workspace enablements arrive together in a single response. A request may include `limit` or `page` and both are accepted, but neither alters what comes back, and `next_page` is `null` every time.

The `limit` parameter is the one most likely to cause confusion. It is an optional number described as results per page, ranging from 1 to 100 and defaulting to 20. A reader might infer that a rule enabled in 35 workspaces would return only the first 20 unless `limit` were raised. That inference is wrong for this endpoint: all 35 explicit enablements are returned whether `limit` is omitted, set to 1 or set to 100.